**What goes where in a Claude Code plugin folder**

*First time building a plugin to load through the Claude Agent SDK. Which folders and files can it have, and what is each one for?*

A Claude Code plugin directory can include these items, all relative to the plugin root:

- `.claude-plugin/plugin.json` is the manifest, which is optional.
- `skills/` holds Agent Skills.
- `commands/` holds skills written as flat `.md` files; new plugins should use `skills/` instead.
- `agents/` holds custom agents, such as `specialist.md`.
- `hooks/` holds event handlers, defined in `hooks.json`.
- `.mcp.json` holds MCP (Model Context Protocol) server definitions.

Note that `.mcp.json` is a file sitting directly at the plugin root, while the manifest goes inside `.claude-plugin/`. The path you give the SDK is the root directory that contains these items.